Tracing a login for a class-scheduling tool, a developer at a fitness-club chain notices that the redirect after sign-in carries the login server's own issuer. She has been planning to rewrite the published login addresses and wonders whether this matters.

It decides the method. For an MCP server behind an MCP tunnel in Claude Enterprise, an authorization server that adds its own issuer to the redirect after sign-in, as Keycloak does, calls for Tunnel OAuth configuration (URLs held in a connector setting) instead of split metadata (tunnel hostnames written into the metadata documents).

Any one of these also points to Tunnel OAuth configuration:

- Clients on your own network read the authorization server's metadata or `/.well-known/oauth-protected-resource` to sign in.
- You can't edit both documents.
- You prefer that they contain no tunnel hostnames.

The method needs a new connector, so connected members must connect again.